**Q: Rust service, Java batch job, Python notebook. All three need Claude rate limits. Is there one resource or separate ones for org and workspace?**

There are two. The Anthropic SDKs expose the Rate Limits API as an organization-level resource and a workspace-level resource nested under workspaces.

Python uses attributes:

```python
client.organization.rate_limits
client.organization.workspaces.rate_limits
```

Rust uses method calls with snake_case names:

```rust
client.organization().rate_limits()
client.organization().workspaces().rate_limits()
```

Java uses method calls with camelCase names:

```java
client.organization().rateLimits()
client.organization().workspaces().rateLimits()
```

In each pair, the first line covers limits applied at the organization level and the second covers a workspace's limits. All of them are Admin API endpoints; the SDK's default client reads the Admin API key from `ANTHROPIC_API_KEY`, and single-workspace keys don't work.